# Upgrade checklist for Claude Code telemetry dashboards

Several Claude Code versions changed what its OpenTelemetry metrics contain. Review each threshold that an upgrade crosses.

**v2.1.312: MCP server names.** On the cost counter, `claude_code.cost.usage`, a remote MCP server with a fixed URL that a plugin from Anthropic's official marketplace declares appears verbatim in `mcp_server.name` as `plugin_<plugin>_<server>`. Its `mcp_tool.name` can still be `"custom"`. The server name also becomes `"custom"` when the plugin's marketplace copy didn't come from Anthropic's registered source, such as one mounted from a seed directory in a cloud session.

**v2.1.326: cost totals.** With credentials such as an API key, a cloud account, or an Enterprise `/login` sign-in, the cost counter includes Claude Code's own auto mode classifier requests. Expect a possible step up and annotate cost charts at the upgrade date.

**v2.1.335: Bitbucket Cloud repositories.** This item applies where `OTEL_METRICS_INCLUDE_REPOSITORY=true` adds the `vcs.*` repository attributes. Earlier versions reported a remote on `ssh.bitbucket.org` with that host in `vcs.repository.url.full` and omitted `vcs.provider.name`. The remote now yields the same values as one on `bitbucket.org`, so check filters that match the older host.

**v2.1.348: third-party names.** `plugin.name` names the plugin that provides the active skill or subagent, or the plugin whose `$.model` call made the request. Official-marketplace names appear verbatim, and third-party names can be replaced with `"third-party"`. From this version, third-party plugin and skill names can appear verbatim in `plugin.name` and `skill.name` when `OTEL_LOG_TOOL_DETAILS` is unset. To hide them in both attributes, set:

```bash
export OTEL_LOG_TOOL_DETAILS=0
```